# Debugging diary: a coding agent that never read its cache

**Monday.** My agent runs `claude-opus-5-6` on the Claude API with prompt caching, and `usage.cache_read_input_tokens` stays at zero. I turned on cache diagnostics by sending a `diagnostics` object on every request, with the previous response's `id` as `previous_message_id`. From the second turn on, `cache_miss_reason.type` is `tools_changed`. The agent has had the same five tools all month.

**Tuesday.** Adding or removing a tool is only one trigger. A reordered `tools` array counts, and so does `input_schema` JSON that is serialized non-deterministically. My plugin loader builds the list in whichever order plugins finish loading. I fixed the order and sorted the schema keys.

**Wednesday.** The reason changed to `messages_changed`. My fix did not cause this. The response names only the earliest divergence, so this second problem had been hidden behind the first. The new type tells me that model, system and tools now match and that an earlier entry in `messages` was altered, reordered or removed. Appending new turns would not produce it.

**Thursday.** I found two causes. A helper shortens old `tool_result` blocks before resending them, and my storage layer rebuilds assistant turns from its own format, so they come back serialized differently. Both are edits to history.

**Friday.** History is now append-only. Assistant `content` and tool results are stored as they are and echoed back verbatim. Turns that send a real previous ID now return `diagnostics: null`, and cache reads are high.